`./bin/setup.sh` is the provisioning script of Anthropic's Deal Desk workshop on Claude Managed Agents. It provisions the environment, the sub-agents, the coordinator (at v1, with no sub-agent roster), the memory store and the files, then writes the IDs back into `.env` and copies that file into each app. It runs after `.env` has been created and the API key filled in:

```bash
cp .env.example .env
# Fill in ANTHROPIC_API_KEY.
./bin/setup.sh
cd starter && bun install
```

The app then starts with `bun dev` and is served at http://localhost:3000.